The meta-ads component belongs to Meta Ads by Markifact, a plugin in the Claude marketplace. Its job is working with Meta Ads, that is, Facebook and Instagram ads, through Markifact. The plugin's listing names uses that include Meta Ads reports, account audits, creative fatigue and wasted spend reviews, audiences, lead forms, and changes to campaigns.